**Case Comparison: Three Names Drawn in the Claude 4 Invite Sweepstakes**

Imagine three eligible people whose entries were drawn in the Claude 4 Invite Sweepstakes, Anthropic's 2025 referral promotion for Claude.ai users. Each stood to receive a four-month subscription to the Claude Max 5x Plan, approximately a $400 value. Across the promotion, the Official Rules stated a total prize value of approximately $40,000.

**Aiko, a non-paying user.** She read the notification email and sent the requested information the next day, well within 72 hours of the date the notice was sent. As someone who paid nothing for Claude, she received the Max 5x subscription at no cost.

**Ben, a current subscriber.** He also answered on time. Because he had paid subscription time remaining, he received a pro-rata refund, which is a refund proportional to that remaining time. He could not hand the prize to a colleague, because winners were not permitted to transfer or substitute it, and the limit of one prize per person ruled out a second win.

**Carla, who replied after five days.** Her answer arrived after the 72-hour window closed, so she forfeited the prize. Anthropic had the option to award it to an alternate winner. Had the notification, or the prize itself, been returned as undeliverable, she could have been disqualified and an alternate winner selected.

Being drawn made each of them a potential winner only. The timely email response separated Aiko and Ben from Carla.